Suppose one profile is bound at @Claude's org scope, a second to a Slack workspace's agent scope, and a third to the agent scope of a channel in that workspace (agent scopes being overlays bound to Slack surfaces). A mention of `@Claude` in that channel gets all three, since each binding anywhere along the chain takes effect. This additive union, handled apart from other fields, is how identity profiles resolve in the `config-guide` skill of Anthropic's claude-tag-troubleshoot plugin.